To have a record of finishing Teaching AI Fluency appear in their account, a Claude Academy learner has to score at least 80% on the course's final quiz. Reaching the quiz is not enough, because the award depends on a passing result. What gets added to the account at that point is the course's completion badge.